Lowers, raises, shifts, introduces: these are the four kinds of effect to record when checking how an AI tool changes the costs of a creative project. The mapping covers a single tool and is done separately for each stage of a real project. Claude Academy's course AI Fluency for Creative Work sets this task as the middle step of its Production Lens Audit.